The Agents API defines agent configurations for Claude Managed Agents, the managed agent infrastructure reachable through the Claude API. Configurations defined with it are reusable and versioned. The API is in beta, and beta features are accessed with beta headers. It has these endpoints:

```
POST /v1/agents
GET  /v1/agents
```